A grant-proposal drafting app calls Claude through the Converse API on Amazon Bedrock's `bedrock-runtime` endpoint. Its developer has heard that Claude Platform offers a way to resume messages and wants to try it, but is unsure whether Bedrock has it or which call to use.

The feature is Resumable Messages. It is supported on `bedrock-runtime` in beta, and it is used through the InvokeModel API, so the app's calls for it should go through InvokeModel. Anthropic's SDK and the `ant` CLI already call InvokeModel on this endpoint. Because the feature is a beta, placement matters too: InvokeModel reads betas from the `anthropic_beta` array in the request body, not from a header. With Anthropic's Python SDK, names passed in the `betas` argument of `client.beta.messages.create` are put in the request body.